Four `Registered tunnel connection` lines in the logs of cloudflared, the tunnel agent, are the expected sign that a Docker-based Anthropic MCP tunnel has come up after `docker compose up -d`. The proxy side is checked separately: mcp-proxy should log `route configured` once for each route. If either search finds nothing at first, it should be run again, since the containers need a few seconds to start; troubleshooting begins only if the results stay empty. These checks make up Step 9 of the `/create-docker-mcp-tunnel` command.